# How to archive one thread of a Managed Agents session

The Claude API's beta sessions endpoints include Archive Session Thread, which archives a single execution thread inside a Managed Agents session. You need two strings, the session's id and the thread's id, and both go in the URL path:

`POST /v1/sessions/{session_id}/threads/{thread_id}/archive`

**1. Build the request.** With curl, it looks like this:

```bash
curl https://api.anthropic.com/v1/sessions/$SESSION_ID/threads/$THREAD_ID/archive \
    -X POST \
    -H 'Content-Length: 0' \
    -H 'anthropic-version: 2026-10-21' \
    -H 'anthropic-beta: managed-agents-2026-04-01' \
    -H "Authorization: Bearer $ANTHROPIC_API_KEY"
```

**2. Choose your headers.** The endpoint defines three headers, and each is optional. `anthropic-version` takes a string, `anthropic-beta` takes an array of beta names, and `anthropic-workspace-id` takes a string. The example sends the first two and omits the workspace header.

**3. Read the response.** What comes back is the thread itself, a `BetaManagedAgentsSessionThread` object whose `type` is `"session_thread"`. Besides `type`, it has eleven fields:

- Identity and lineage: `id`, `session_id`, `parent_thread_id` and `workflow_run_id`
- Configuration: `agent`
- Timestamps: `created_at`, `updated_at` and `archived_at`
- State and measurements: `status`, `stats` and `usage`

**4. Look at `archived_at`.** This field holds the date-time at which the thread was archived. A null value means that the thread is not archived, so code that parses the field as a date must allow for null first.